# Briefing for platform administrators: managed settings and gateways

**Audience:** teams that run apps built on the Claude Agent SDK for TypeScript under managed settings, meaning settings that an organization sets for its users.

**Fixing the effort level.** Version 0.3.340 added `lockedEffortLevel` to the SDK's `Settings` type. It is a managed setting, and it holds an effort level that people can't change.

**Adding HTTP headers.** Version 0.3.341 added the `customHeadersHelper` setting. Its value is a command, and that command prints HTTP headers as JSON. The headers are added in two places: on model requests, and on requests to a Claude apps gateway.

**Noticing plugins that failed to install.** Managed settings can name marketplaces and plugins, and 0.3.341 made installation failures visible through two channels.

1. A line is written to stderr when a marketplace or plugin from managed settings can't be installed. An app that merges stderr into stdout will see this line in its combined output, so tell the owners of such apps to expect it.
2. The `plugin_errors` field in the init message now also lists managed plugins that are missing because they, or their marketplace, weren't installed.

The second change can surface as a new failure. Suppose a deployment script stops whenever `plugin_errors` has entries. If a managed plugin was already missing before the upgrade, the script can begin failing on 0.3.341 although the app's own code is unchanged. When that happens, look at whether the listed plugin and its marketplace were installed.